Claude's code execution tool, which runs Bash commands and file operations in a sandboxed container, is requested under a dated type string. Four such strings can appear in Claude API code:

| Tool type | Standing |
| --- | --- |
| `code_execution_20260521` | Current, latest |
| `code_execution_20260120` | Current |
| `code_execution_20250825` | Current |
| `code_execution_20250522` | Legacy, Python only |

Each current version builds on the one before it, and every supported model accepts all three. On Claude Haiku 4.5, the two newer versions behave like `code_execution_20250825`, because programmatic tool calling and REPL state persistence aren't available on that model.